**A deployment mode served by a bootstrap server has no effect in Claude Desktop**

Administrators who send Claude Desktop's deployment mode through a bootstrap server (remote configuration) will find that the app disregards the value. This setting counts only when device management or a local configuration file supplies it. A local file that selects `3p`, one of the three allowed values along with `any` and `1p`, looks like this:

```json
{
  "authentication": {
    "deploymentMode": "3p"
  }
}
```

The enum key is named `deploymentMode` in both MDM and JSON, and it arrived with v4.16336.0 (2026-11-03).